**Symlink checks when saving a workflow**

The symlink check runs before Claude Code writes a saved dynamic workflow, a script that orchestrates subagents, to disk. Instead of writing through a symlink, Claude Code shows an error. For the project location it refuses if `.claude`, `.claude/workflows`, or the target file is a symlink. For the personal location, `~/.claude/workflows/`, it refuses only when the target file itself is a symlink. A `~/.claude` directory managed by a dotfiles tool therefore still works.